# Briefing: Archived Keys and Archived Values in Claude API Project Tags

**Scope.** In the Claude API's beta organization endpoints, a project tag key is a named tag belonging to an organization, and a project can hold a value for it. Both keys and the values on their lists can be archived. Of the seven error codes documented for Project Tag Keys, all with HTTP status 400, two are named for archiving.

**Archived keys stay readable.** Get Project Tag Key retrieves a single key, archived or not:

```
GET /v1/organizations/apps/project_tag_keys/{project_tag_key_id}
```

**Archived keys restrict changes.** The code `tag_key_archived` says that the key is archived. No values can be added to it. A project's value for the key has two permitted outcomes, removal or being sent back unchanged.

**Archived values can only be kept.** The code `tag_value_archived` applies to a key that accepts any value except the archived values on its list, when the submitted value is one of those. Only a project that already has the value can keep it, and the advice in other cases is to use another value.

**Telling the errors apart.** Every code has its own `details` object that carries the `error_code`. For an archived key the object is `BetaTagKeyArchivedErrorDetails`, which looks like this:

```json
{ "error_code": "tag_key_archived" }
```

For an archived value it is `BetaTagValueArchivedErrorDetails`. The other five codes follow the same pattern: `tag_key_not_list`, `tag_value_not_on_list`, `too_many_listed_tag_values`, `too_many_unlisted_tag_values` and `unknown_tag_key`.